**Which MCP server names are safe when migrating to Claude Opus 5.6**

A short name built only from ASCII letters, digits, hyphens, and underscores carries over from Claude Opus 5.5 to Claude Opus 5.6 untouched. Names outside that pattern call for a test, followed by a rename of the server if the request is rejected. A colon is one known cause of failure: `localhost:8080` draws a 400 error on Claude Opus 5.6 for that reason. This breaking change affects requests that use the Claude API's MCP connector.